**We're about to push our first managed settings for Claude Code, just to hold the 1M compaction size. Some people use the Desktop app, a few in WSL. Anything to watch for?**

Two things. On a computer that runs the Desktop app and has no managed settings yet, set `parentSettingsBehavior` to `"merge"` alongside your `modelSettings` entry, so Desktop's own policy still applies:

```json
{
  "parentSettingsBehavior": "merge",
  "modelSettings": {
    "claude-opus-5-5": { "autoCompactWindow": 1000000 }
  }
}
```

Second, Desktop turns off WSL sessions on managed devices. If your Desktop users on Windows work in WSL, allow WSL sessions as part of the same rollout. The `autoCompactWindow` value sets how full the context gets before Claude Code compacts the conversation, and each 1M model version needs its own entry.